A developer generating a typed API client for a ski-resort concierge agent likes to add a short comment above each route. She has reached the part that supports automatic memory reorganization and wants to know which routes the data handling notes cover.

That part is dreams, a research preview feature of Claude Managed Agents that builds a new memory store from an existing one plus past sessions. The data handling status listed for dreams has two halves. They are not eligible for HIPAA, which holds for all Managed Agents sub-features. They are also not eligible for zero data retention (ZDR), except for self-hosted Managed Agents under Legacy ZDR.

The status applies to these endpoints:

- `/v1/agents`
- `/v1/sessions`
- `/v1/environments`

Her comment on `/v1/sessions` can add that sessions are stateful resources whose transcripts persist until deleted.